**Order of work when a credential needs a new host**

To give an agent a secret for a host that your self-hosted Claude Managed Agents server doesn't yet allow, start on the server. Put the hostname on the server's list and make the edit take effect, using `docker compose up -d` for Docker Compose or the "Apply a change to the settings file" steps for Kubernetes. Only then create the environment variable credential, with `networking` of type `limited`. The server answers `400` if the type differs, or if any entry of `allowed_hosts` is absent from that list, `egress.allowed_hostnames`.